**Statelessness in the Anthropic API**

A chat window can give the impression that Claude remembers what was said a moment ago. At the level of the Anthropic API, it does not. The API is stateless, which means that neither the API nor Claude stores conversation history or messages. Every request is completely independent, and nothing from a previous exchange carries over to the next one.

A multi-turn conversation is a series of exchanges in which later messages depend on earlier ones. Since the Anthropic API keeps no record between requests, the job of tracking such a conversation falls to the developer. If Claude is to remember context from earlier messages, the application's own code has to hold the conversation state.

Holding that state has two parts. First, the code manually maintains a list of all messages in the conversation. Second, it sends that complete message history with every request.

Each entry in the list is a dictionary with two keys. The `role` key says who produced the message, and the `content` key holds the text. In Python the two kinds of entry look like this:

```python
{"role": "user", "content": text}
{"role": "assistant", "content": text}
```

Messages written by the person carry the role `user`. Replies that Claude gave earlier in the conversation carry the role `assistant`. When Claude appears to recall an earlier answer during an API conversation, it is reading that answer from the `assistant` entry that the application placed in the current request.